facebook-post-approval-packet is one of the 12 Agent Skills in Facebook Posts Skills - Automations.app, a plugin in the Claude marketplace. According to the plugin's listing, the skill prepares an exact handoff for an organic Facebook Page post, which a human can review and then publish in their authorized composer. Its scope is organic Page posts only, and it is not for Ads, Reels or publishing.